**Which Zoom webhook events track a meeting**

To learn that someone has joined or left a Zoom meeting, a webhook server listens for `meeting.participant_joined` and `meeting.participant_left`. The beginning of a meeting arrives as `meeting.started` and its end as `meeting.ended`. A change to the meeting's details arrives as `meeting.updated`, while creation and deletion have their own events, `meeting.created` and `meeting.deleted`. All seven appear in the table of common event types in the partner-built Zoom plugin's webhook server example.